**How to find your way around the scientific-problem-selection skill**

These steps apply to the scientific-problem-selection skill in the Bio-Research plugin of Anthropic's knowledge-work-plugins repository.

**Step 1: Pick a starting point.** The first of the skill's seven design principles is conversational entry, with three clear starting points: pitch an idea, share a problem in a current project, or ask a strategic question.

**Step 2: Expect questions.** Under the principle of thoughtful interaction, the skill asks clarifying questions, and low confidence prompts a request for more input. A related principle, building specificity, has detail emerge progressively through targeted questions.

**Step 3: Open the file for the component skill you need.** Detailed documentation sits in the `references/` folder, one file per skill:

```
01-intuition-pumps.md
02-risk-assessment.md
03-optimization-function.md
04-parameter-strategy.md
05-decision-tree.md
06-adversity-planning.md
07-problem-inversion.md
08-integration-synthesis.md
09-meta-framework.md
```

**Step 4: Choose an order.** The numbering follows the full workflow: idea generation, feasibility, success metrics, flexibility, planning of execution and evaluation, failure modes, pivot strategies, synthesis into a coherent plan, and orchestration of the whole. The flexibility principle also lets you use the skills independently or iteratively instead of sequentially.

**Step 5: Check claims against evidence.** Literature integration calls for PubMed searches at strategic points for validation. Scientific rigor means that claims about generality and feasibility should be evidence-based.

**Step 6: Collect the output.** The concrete-outputs principle states that every skill produces tangible documents of 1-2 pages.